Tomasz, a compliance officer, needs to record whether his organization's upgrade to broader Claude coverage actually went through. A colleague points at a HIPAA label that has been visible for months and says that settles it.

It doesn't. Their Claude Enterprise organization was already on the Claude Code and Cowork (local mode) configuration, and for an organization in that position an older HIPAA label doesn't confirm the move to the unified HIPAA configuration, the setting under which the Business Associate Agreement can also cover unified Claude, cloud sessions, cloud scheduled tasks, and Remote Control.

The place to check is Organization settings > Data and privacy, which must show that the unified HIPAA configuration is applied. The `/status` check in Claude Code and the title bar label in Claude Desktop can't replace it, because they confirm local coverage only.